When a production Zoom SDK integration is upgraded, the path with the smallest risk is preferred to the fastest one. Reading the newest release notes alone is never assumed to be enough, and every release that falls between the customer's version and the target always has to be processed. These three points are the operating rules of the SDK Upgrade Workflow, a reference file in the Zoom plugin for Claude.